The Bio-Research plugin, part of Anthropic's anthropics/knowledge-work-plugins GitHub repository, sorts its connectors into nine categories. They are literature, scientific illustration, clinical trials, chemical database, drug targets, data repository, journal access, AI research and lab platform. Each category has a matching placeholder that plugin files use for the user's connected tool, such as `~~drug targets` or `~~lab platform`.